**Can I drop the `base64` step from my PDF script?**

*My wrapper encodes a scan before building the request for Claude. I've switched to Anthropic's `ant` CLI and wonder if that step is redundant now.*

Yes, remove it. `ant` base64-encodes binary files automatically when you reference them with `@`, so the PDF path goes straight into a document block's `data` field:

```sh
ant messages create --model claude-opus-5-6 --max-tokens 1024 \
  --message '{role: user, content: [
    {type: document, source: {type: base64, media_type: application/pdf, data: "@./scan.pdf"}},
    {type: text, text: "Extract the text from this scanned document."}
  ]}'
```

To choose the encoding yourself, use a prefix: `@data://` forces base64 and `@file://` forces text. Keep the reference quoted.